Hana's research agent queries a slow archive of weather records, and long gaps separate its requests. She worries that the environment running Claude's script may be gone by the time her results arrive, and she wants to see how long it lasts.

Her agent uses Programmatic Tool Calling (PTC), in which Claude writes code that calls tools inside a code execution container, through the Claude API's beta messages API. The Claude Cookbook tutorial of November 24, 2025 tracks that container in Python after each response: `response.container.id` identifies it and `response.container.expires_at` gives its expiration.

```python
if hasattr(response, "container") and response.container:
    container_id = response.container.id
    print(f"\n[Container] ID: {container_id}")
    if hasattr(response.container, "expires_at"):
        print(f"[Container] Expires at: {response.container.expires_at}")
```

If the container has expired, the workflow must be restarted. The tutorial's own run completed before expiration.